**A failed reply that doesn't come back after a restart**

Oksana, a documentation engineer, sent a slash command to a Claude Code job from her session list, and the message couldn't be delivered. She expected it to be held and sent when the session next restarted, but it never ran.

She had sent a peek reply, a message typed while checking on a background session's row in agent view (research preview). Claude Code v2.1.290 stopped saving an undeliverable peek reply for the next restart in two cases:

- The reply starts with `/`.
- The reply answers a question with predefined choices while the session's process is running.

Her message began with `/`, so the first case applied. On v2.1.290 or later, Oksana should treat such a reply as unsent. If she still wants the command to run, or still needs to pick one of the offered choices, she sends it again herself.